**Under what terms is contributed code shared?**

An engineering manager learns that someone on his team wants to send an improvement upstream to the C# library they use for the Claude API. Before he approves the time, he asks a simple question: what terms will apply to the code once it is contributed?

The library is the Anthropic SDK for C#, and the answer is in CONTRIBUTING.md in the GitHub repository anthropics/anthropic-sdk-csharp. It states that by contributing to the repository, "you agree that your contributions are licensed under the Apache License, Version 2.0", and it points to the repository's LICENSE file. The agreement follows from the act of contributing. The README names the same license for the project itself. To see the full terms, the manager reads the LICENSE file.